Once a prompt for logging sales calls gives the right activity log format, there is no need to retype it each day. It can be stored with the icon that appears below a successful prompt, then started by typing "/" and picking it, or set on a schedule for its next run. In Claude in Chrome, the browser extension available on all paid plans, a prompt saved this way is called a shortcut.